**Q: Is /close in Unpaid Intern the one that leaves me a record of the day and tells me where to start next time?**

It is. The Claude marketplace listing for the Unpaid Intern plugin gives four outputs for /close: a day log, the live threads, unfinished work, and the first move for the next session. The day log is the record you're asking about, and the first move is the starting point for when you come back. A different command, /briefing, covers the day from another angle, with what needs you, the calendar, what you are waiting on, and prep for tomorrow.